When a person asks how a particular PandaDoc feature works, or how to set it up, the PandaDoc plugin for Claude has a skill meant for the question. That skill handles both product and developer topics and relies on two bodies of material: PandaDoc's current Help Center and its developer documentation. The Claude marketplace listing gives its name as `pandadoc-documentation`.